**Q: I read `id` from delete responses in the Anthropic Rust SDK, including the Claude Tag ones. Is that still the right field? Also, what Claude Tag Bundle support is there?**

The `id` field has been deprecated in favor of resource-named ID fields, meaning ID fields named after the resource. The Anthropic SDK for Rust made that change in two steps: version 0.3.0 (2026-12-18) added the new fields to Claude Tag delete responses, and version 0.4.0 (2026-12-21) added them to more delete responses, deprecating `id` each time. Switch to the resource-named field where a response has one. As for Claude Tag Bundles, version 0.5.0 (2026-12-22) added creating and renaming them, plus support for Claude Tag Bundle credentials and domains.